**`system` and `tools` after a rollback**

The `system` and `tools` values for a running Claude API conversation come from its last successful request, on any model with preserved thinking. Its newest thinking was produced after that version. Reverting the conversation to an older version would therefore make the newest thinking invalid. Pinning doesn't exempt a conversation from safety changes. A tool removed for safety reaches it through an appended `tool_removal` block, sent in a system message with the matching beta header, and an instruction changed for safety arrives as an appended system message.